**Async tools: one name, two launches on December 9, 2026**

Async tools shipped on two Claude Platform surfaces on December 9, 2026. One launch was on the Messages API. The other was a beta for Claude Managed Agents, where the feature was switched on per session by including this setting when the session was created:

```json
"async_tools": {"type": "enabled"}
```

In both places the purpose was to let work continue while a tool call ran. The Managed Agents beta came with a caution: turning async tools on changes how your client answers tool calls.